**The `%` motion in Claude Code's vim NORMAL mode**

`%` jumps to the matching bracket in NORMAL mode of Claude Code's vim editor mode. It handles three kinds of pairs: `()`, `[]` and `{}`. When the cursor isn't on a bracket, the motion starts from the next bracket on the current line and jumps to that bracket's match. The `%` motion requires Claude Code v2.1.301 or later.